**Session-scoped scheduled tasks and Claude Code usage**

A session-scoped scheduled task in Claude Code fires on its interval while the session is idle. Each time it fires, Claude reads your full context. In a session that has been open for hours, these repeated reads are one reason usage can climb well beyond what your own activity would suggest.